Federal Register entries, agency RSS posts and paid feed alerts all count as untrusted input in Anthropic's Reg Monitor template, part of the claude-for-legal repository. To contain that material, the Managed Agent uses three-tier isolation and lets a single tier handle it. That tier gets no connectors, holds just three tools (`Read`, `Grep` and `WebFetch`), and returns its results as JSON that is capped in length and validated against a schema. The worker in that role is `feed-reader`.